The wrapped command string of Anthropic Sandbox Runtime (srt) on Linux runs as one argument of `sh -c`, which Linux caps at 32 pages (128 KiB with 4 KiB pages). A profile that would not fit with 4 KiB to spare has its mounts written to an unnamed `O_TMPFILE` file, held open by the wrapping process and read by bubblewrap through `--args` on fd 9. The environment and the command stay on the command line.

```
/bin/sh -c '…' srt-args /proc/<wrapping pid>/fd/<n> bwrap … --args 9 …
```